After a remote Model Context Protocol (MCP) tool has drawn a sales chart, the user might ask which month was weakest. The next Messages API request resends the earlier assistant message exactly as it arrived, chart included, and that chart is counted against the request's image limits. Claude's beta MCP connector also needs the same header as on the first turn, so the Anthropic Python SDK call to `client.beta.messages.create` keeps `betas=["mcp-client-2026-11-21"]`.